Stage-lighting software for a concert venue has its own small HTTP client and no SDK for Claude. Its maintainer wants the program to launch an agent that tidies show files, and he needs to know what to attach to each outgoing request.

Raw HTTP access to Claude Managed Agents suits this case: a developer who needs HTTP directly or works without an SDK. Four common headers accompany the calls:

| Header | Value | Role |
|---|---|---|
| `anthropic-beta` | `managed-agents-2026-04-01` | Names the beta |
| `anthropic-version` | `2026-10-21` | API version |
| `x-api-key` | the API key | Carries the key |
| `Content-Type` | `application/json` | JSON request body |

The beta value and the version value are different strings with different dates, each in its own header. His client sends the same four headers on `POST` requests to `/v1/environments`, `/v1/agents` and `/v1/sessions` at `https://api.anthropic.com`.